An application that runs Managed Agents sessions, works with Files and Skills, and also calls Messages and Models needs more than inference access from its federated Claude API token. It needs no administrative access, though. Workload Identity Federation has a scope for this range: all non-administrative endpoints in the rule's workspace, streaming and token counting included, equal to what a workspace API key there can reach. Set the federation rule's `oauth_scope` to `workspace:developer`.